After a dependency update, a developer at a legal-tech vendor sees her type checker complain. Code annotated with `BetaSkill` reads `skill_id`, `type` and `version`, and the type no longer seems to describe that object.

The name changed meaning in version 1.2.0 (2026-08-27) of the Anthropic Python SDK. The Beta Messages type for a container skill reference, with those three fields, was renamed from `BetaSkill` to `BetaContainerSkill`. The request-side `BetaSkillParams` kept its name.

`BetaSkill` became the Skill object returned by `client.beta.skills.create()`, `retrieve()` and `list()`, replacing `SkillCreateResponse`, `SkillRetrieveResponse` and `SkillListResponse`. Skill versions became `BetaSkillVersion` and `BetaDeletedSkillVersion`, replacing the `Version*Response` types.

She fixes her annotations by switching the container reference to the new name:

```python
from anthropic.types.beta import BetaContainerSkill

def describe(ref: BetaContainerSkill) -> str:
    return f"{ref.skill_id} {ref.type} {ref.version}"
```